**What can I actually do with plugin marketplaces through the Claude API?**

The beta organization part of the Claude API reference has a group of Plugin Marketplaces endpoints, all under `/v1/organizations/plugin_marketplaces`. A plugin marketplace is where Plugins live, and five operations are available: list marketplaces, get a marketplace, update a marketplace, validate a marketplace repository, and validate a marketplace archive.

```
GET  /v1/organizations/plugin_marketplaces
GET  /v1/organizations/plugin_marketplaces/{marketplace_id}
POST /v1/organizations/plugin_marketplaces/{marketplace_id}
POST /v1/organizations/plugin_marketplaces/validate_repository
POST /v1/organizations/plugin_marketplaces/validate_archive
```

The two `GET` requests list marketplaces or fetch one by ID. The first `POST` sets a marketplace's default installation setting, and the last two check whether a marketplace would synchronize into claude.ai.